**I'm putting together a setup where one agent gathers numbers about locations and a second agent reviews them. A colleague mentioned Emem has something for this. My understanding is that its figures come with some kind of citation the other agent can verify without going online. Have I got that right?**

Yes, that matches what the Emem listing in the Claude marketplace says. The plugin includes what it calls the world fact agent, which you can ask about any place. Each number is cited by a token, and another agent can check that token offline. The listing's own wording is: "Ask the world fact agent about any place and cite every number by a token another agent checks offline."

For your two-agent arrangement, that means the reviewing agent would check the token attached to each figure. The listing also says Emem can hand work between agents.